**Unassigned** users in Claude for Government, who have no seat and no model access, are not all seated automatically when the organization adds more seats later. The added seats go automatically only to those **Unassigned** users who are in a directory group that is mapped to a seat tier. Each remaining user needs someone to pick a tier. An organization owner can choose it, and a tenant administrator can also do so from the organization's admin view.